An engineer at a language-learning app tightens a colleague's IAM policy for Claude Platform on AWS, then sees that the colleague can still open cost charts in the Claude Console. He suspects a broken policy.

The policy may be fine. IAM action checks happen at the AWS gateway, and some Console pages send requests straight to Anthropic, bypassing those checks. The pages entirely outside the gateway are **Usage**, **Cost**, **Logs**, **HIPAA compliance**, and **Spend limits**. Three others are mostly outside it, with one gateway-backed part each:

- **Rate limits**: the **Request higher limits** button.
- **Agents overview**: the list of agents.
- **Compliance**: the **Compliance API** toggle.

The Console role still counts. Developer has read access to usage, cost, and rate limit information, which explains the charts, while Logs, HIPAA compliance, and Compliance require Admin.